`web_fetch_20260209` and every later web fetch version switch on dynamic filtering in the Claude Messages API, meaning Claude can write and run code that filters fetched content before it enters context. Picking the version is what enables it. In Python:

```python
tools=[{"type": "web_fetch_20260318", "name": "web_fetch"}]
```

The filtering runs on the code execution tool, which the API activates for the request on its own, so `tools` needs no entry for it. Supported models are Claude 4.6 and later plus Claude Mythos Preview. Microsoft Foundry deployments hosted on Azure offer only `web_fetch_20250910`, which lacks the feature.